**Letter to a new teammate: why our Claude history is append-only**

Welcome aboard. You will notice that our Claude API client never edits a stored conversation, and the reason is a feature called preserved thinking.

Claude can build on reasoning from earlier turns if we send its thinking blocks back. On Claude models that run the prefix check, such as Claude Sonnet 5.5 and Claude Opus 5.6, preserved thinking decides whether a returned block is usable. Each block has up to three ties: to the content ahead of it, to the model, and, for blocks from some models, to the account.

The first tie is the one that our own code can break most easily. The prefix check looks at the `system` prompt, the `tools` and all earlier messages. Reword the prompt, edit a tool or tidy an old message, and a block that follows the change fails the check. The request can then come back with a 400 error. We therefore add new turns at the end and leave the rest alone. Assistant turns count as earlier messages too, so we store and resend them exactly as the API returned them.

If you ever see `The block is bound to a different conversation` in our logs, you are looking at this feature. Compare the failing request with the one before it, and look for a difference in `system`, `tools` or the older messages.

You may be tempted to reach for `prefix_mismatch_behavior`. That setting selects what the API does with a request that fails the check: return the 400 error, or drop the failing thinking blocks. The second option gets rid of the error, but dropping thinking has a cost, so find out what changed before you choose it.